`list` and `get` are the two `ant profile` subcommands used for inspection in the Claude Platform `ant` CLI. The first shows the profiles, which are the names that sign-ins are stored under. The second reads a single profile, chosen with `--profile`.

```bash
ant profile list
ant profile get --profile other-ws
```

Changing a stored value is the job of a different subcommand, `ant profile set`.